The claude-md-improver skill, part of the CLAUDE.md Management plugin in anthropics/claude-plugins-official, begins with a phase called Discovery, which locates the CLAUDE.md files in a repository. It uses this shell command:

```bash
find . -name "CLAUDE.md" -o -name ".claude.md" -o -name ".claude.local.md" 2>/dev/null | head -50
```

The search matches three file names, `CLAUDE.md`, `.claude.md` and `.claude.local.md`, and `head -50` keeps the first 50 lines of results.